An event planner, Nadia, has three jobs for Claude before lunch: venue research, a budget spreadsheet, and a presentation for her client. Out of habit she starts one, waits for it to finish, and only then types the next, which eats the morning.

The queue is unnecessary in the unified Claude experience, where chat and Claude Cowork share a single conversation. A user can have several tasks running at the same time there. Nadia can give Claude the venue research and then the spreadsheet and the presentation without waiting, and Claude works through the steps of each task on its own. Every request should state the desired outcome, the format, and the inputs.

She needs a Pro, Max, or Ultra plan on web, desktop, or mobile, or a Team or Enterprise plan where **Chat and Cowork unified** is turned on.